Jackson Databind and Swagger Core (OpenAPI 3) are the two annotation families that the Claude Java SDK reads while deriving a structured outputs JSON schema from a class. The Jackson side handles descriptions (`@JsonClassDescription`, `@JsonPropertyDescription`) and the inclusion or exclusion of properties (`@JsonProperty`, `@JsonIgnore`). The Swagger side, `@Schema` and `@ArraySchema`, supplies type-specific constraints. Where both families set the same schema field, Jackson wins.